Repair requests at a bike-share operator arrive as free text. Each one identifies a bike and the dock where it sits, and a few add a comment from the rider. The PHP developer currently flattens dock details into `dockName` and `dockStreet` and stores the string "none" for absent comments.

Structured outputs, the Claude Platform feature that shapes replies to a JSON schema, handle both cases through property types in the Claude PHP SDK:

```php
use Anthropic\Lib\Concerns\StructuredOutputModelTrait;
use Anthropic\Lib\Contracts\StructuredOutputModel;

class Dock implements StructuredOutputModel
{
    use StructuredOutputModelTrait;

    public string $name;
    public string $street;
}

class RepairRequest implements StructuredOutputModel
{
    use StructuredOutputModelTrait;

    public string $bikeId;
    public Dock $dock;
    public ?string $riderComment;
}
```

Because `Dock` implements `StructuredOutputModel`, `$dock` becomes a nested object. The `?` on `$riderComment` makes that field optional. Without it the comment would be mandatory, as the SDK marks every non-nullable property required, which is what happens to `$bikeId` and `$dock`.